"Never call outside websites from the shell" is the line a developer added to the prompt of a school-bus routing agent. He wants something firmer: the agent's commands should reach the district's own map service and nothing else.

In self-hosted Claude Managed Agents, the control point is the sandbox. A worker, the program that runs the agent's shell and file tools, has the network access of the container, VM, or other sandbox it lives in, and every command that the agent runs through it has exactly the same access. Limiting that sandbox to the map service limits the commands. The server's own list of destinations doesn't apply to workers.

If he also runs the optional egress gateway, it is a separate source of traffic. It connects to the hosts that he lists for it and sends them the credential values that he stored for them.